**Worked example: a device team tries the clinical trial protocol skill in Claude Code**

Priya works at a medical device company and holds the initial documentation for a new device. She uses Claude Code and wants to try the Clinical Trial Protocol Draft Generation demo skill, which generates a first draft of a phase 2 or 3 trial protocol.

Installation takes two commands, in this order:

```
/plugin marketplace add anthropics/life-sciences
/plugin install clinical-trial-protocol@life-sciences
```

The first command adds the `anthropics/life-sciences` marketplace. The second installs `clinical-trial-protocol` from it.

Before she uses the skill, Priya reads its README.md. She also treats what she installed as a sample: it is a starting point to be customized for her own use cases. A colleague who plans to upload the skill to Claude.ai reviews it thoroughly and edits it to match his workflow before the upload.

Priya has two open questions about the device, and each one matches something the skill does.

Her first question is how the device is classified and which regulatory pathway it follows. The skill addresses this by searching for relevant FDA guidances and determining classification and pathway from them. It does the same when the product is an investigational drug.

Her second question is what comparable work already exists. For this the skill turns to OpenFDA and ClinicalTrials.gov, which it reviews for predicate devices and similar trials.